An investor newsletter indexes company announcements so Claude can cite them. Its new engineer asks how the embedding model is told that an announcement is material to be found and not a reader's question.

The answer is `input_type="document"`. The index uses Voyage AI embeddings, which are numerical vectors of meaning from a third-party provider, since Anthropic supplies no embedding model. With that setting, Voyage AI attaches `"Represent the document for retrieval: "` to the front of the text and then embeds the result. An announcement beginning "Apple's conference call to discuss fourth fiscal quarter results..." is therefore embedded as "Represent the document for retrieval: Apple's conference call to discuss fourth fiscal quarter results...".

Over HTTP, the request carries the unaltered text:

```bash
curl https://ai.mongodb.com/v1/embeddings \
  -H "Content-Type: application/json" \
  -H "Authorization: Bearer $VOYAGE_API_KEY" \
  -d '{
    "input": ["Sample text 1"],
    "model": "voyage-4",
    "input_type": "document"
  }'
```

Readers' questions use `"query"` instead.